When the server blocked a command from an architecture studio's file-organizing agent, the developer wrote recovery code with two branches: force the action through, or restart the session that she assumed had died. Neither branch matches what happens.

With the `auto` permission policy in Claude Managed Agents (beta), the server evaluates each tool call first and denies those it finds high-risk. The client cannot override that denial, so the first branch has nothing to call. Approval through `user.tool_confirmation` is for calls whose `evaluated_permission` is `"ask"`.

The second branch is unnecessary because the session keeps running. The agent receives an error tool result with `is_error` set to `true` (`isError` in Java and PHP, `IsError` in C# and Go) and this content:

```
Permission to use {tool_name} has been denied.
```

Her handler can log the denied event and go on reading the same session's event stream.